**My Claude Managed Agents session went `idle`, so my code treats the task as finished and moves on. Sometimes the work clearly isn't done, though. What am I missing?**

`idle` means the agent is awaiting input, and there are several reasons it might be. It may be waiting for a `user.message` to continue working. It may be blocked until you send a `user.custom_tool_result` or a `user.tool_confirmation`. Or it may be paused because the session reached its budget cap.

The attached `stop_reason` tells you why the agent stopped, so check it before moving on. For example, `requires_action` indicates that the session is waiting on you, and `budget_reached` indicates a pause at the budget. Either one can explain an idle session whose work is incomplete.